An esports league's engineer runs plain Docker Compose and plans to check only the two containers that connect claude.ai to the match-results MCP server. A Helm chart seems irrelevant without Kubernetes.

A Claude Enterprise MCP tunnel release has three artifacts, all signed by Anthropic's release workflow, and the verification covers all three on the Docker Compose route as well:

```
us-docker.pkg.dev/anthropic-public-registry/charts/tunnel@<chart-digest>
us-docker.pkg.dev/anthropic-public-registry/images/tunnel-gateway@<gateway-digest>
us-docker.pkg.dev/anthropic-public-registry/images/tunnel-client@<client-digest>
```

The first is the Helm chart, the second is the proxy image, and the third is the tunnel client image. Each digest starts with `sha256:` and comes from the MCP tunnel releases page.

Docker doesn't check these signatures, and neither do Helm or Argo CD. The engineer checks them with cosign 3 or later before each install or upgrade, and deploys only when all three verify.